**Setup guide: alert channels for a platform offering Enterprise Frontier Safeguards**

Two kinds of trouble can affect a customer who gets Enterprise Frontier Safeguards (EFS) through your platform: their approval can change, and their key or bucket can fail. Each has its own signals.

**1. Approval changes.** Anthropic is able to take back a customer's EFS approval, and it can then refuse that customer's requests in any workspace where EFS is on. Failed requests are the slow way to find out. Checking regularly after onboarding surfaces the change sooner, and a webhook can prompt an earlier look. Create the subscription in one of two ways:

- In the Claude Console, subscribe an organization webhook endpoint to **Program status updated**.
- With the API, add `user_profile.program_status_updated` to `enabled_events`. Java and PHP spell the field `enabledEvents`, while C# and Go use `EnabledEvents`.

Organization webhooks exist only on Claude Platform. If your organization is approved to offer EFS, you usually have no access request to file. These events miss some changes, so keep your scheduled checks running.

**2. Key and bucket failures.** When a key gets revoked or disabled, or a bucket fails its daily check, Anthropic usually sends an email, and it goes to your organization, not the customer. Route that mail to whoever will notify the customer holding the key or bucket, because the fix happens in their cloud account. Email should not be your only safeguard: ask customers who run their own bucket to confirm that new objects continue to arrive.

On Claude Platform, add subscriptions to encryption key events and customer-owned storage events as a further signal. Once a failure is known, recover as you would for any failed key or failed bucket.